Prompt caching reads are charged as a fraction of a Claude model's base input price, and that fraction is set by model. Claude Fable 5.2, Claude Mythos 5.2, Claude Fable 5.1, and Claude Mythos 5.1 are at 2.5%. Claude Opus 5.6, Claude Opus 5.5, Claude Sonnet 5.6, and Claude Sonnet 5.5 are at 5%. Other models are at 10%. No one percentage covers every Claude model.